**`display_name` and `latest_version_id` on `BetaSkill` (Ruby SDK)**

`display_name` and `latest_version_id` are attributes of `Anthropic::Beta::BetaSkill`, the Skill object that the beta Skills resource returns in the Anthropic Ruby SDK. Both names date from version 1.67.0 (2026-08-27). `display_name` replaced `display_title`, and `latest_version_id` replaced `latest_version`. The first rename also covers input, since `display_name` is the keyword that `client.beta.skills.create` takes.

```ruby
skill.display_name       # was display_title
skill.latest_version_id  # was latest_version
```